Which commands to run when replacing a connect token on a Claude Enterprise MCP tunnel depends on how the stack was deployed. With Docker Compose, work from the install's deployment directory. With Argo CD or `kubectl apply` (including Kustomize), use the Helm instructions where no tool-specific ones exist. With Helm, the values file is `values.yaml`. A step that says otherwise overrides these rules. If your install was given a different name, substitute it throughout the steps and commands for the default name, `mcp-tunnel`.